Couriers text updates to a grocery-delivery service, and the dispatch assistant's code drops each one into the conversation unchanged, as its own user turn. "All clear, done" from a courier arrives with no hint of who wrote it.

The assistant, on `claude-opus-5-6`, uses async tools on the Claude Messages API, answering slow route calculations with a `tool_result` whose `status` is `"running"` and sending the outcome later. While such a call runs, Claude sometimes takes outside text in a `user` message for that call's result.

Two rules apply when an application relays outside text. Its code should say where the text came from, for example that it is a text message from a courier, and it should not send the text as a `user` message on its own. Risky steps such as refunds still need checks in the service's own code, not Claude's reading of the relayed words.